**Q: We're copying lots of Zoom recordings to S3, and I keep losing track of which meetings are done. How does the Zoom plugin's example remember what has been archived?**

It keeps a database record per meeting. The Recording Download Pipeline example in the partner-built Zoom plugin (anthropics/knowledge-work-plugins) defines a `markAsArchived` function that takes the meeting UUID and the S3 path and upserts a record with four fields. `meeting_uuid` identifies the meeting, `s3_path` says where the copy is stored, `archived_at` is set to the current date, and `deleted_from_zoom` starts as `false`.

```javascript
const db = require('./db');

async function markAsArchived(meetingUuid, s3Path) {
  await db.recordings.upsert({
    meeting_uuid: meetingUuid,
    s3_path: s3Path,
    archived_at: new Date(),
    deleted_from_zoom: false
  });
}
```

The example's cleanup function later queries `archived_at` and `deleted_from_zoom` to choose recordings to remove from Zoom.